**Showing dice instead of describing them**

Amara runs a tabletop role-playing group and followed the "Build your first MCP server for Claude" quickstart to give Claude a dice roller. It works, but the tool hands back a line of text such as `Rolled 3d20: [16, 10, 20] total=46`, and Claude restates it as a list. Her players would prefer to see the dice themselves where they're chatting.

An MCP server, the program that supplies tools for Claude to call, can be given an interactive UI so that a tool displays its result inside the Claude conversation. For Amara, that means adding a small UI to the `roll_dice` tool that shows the dice in the conversation. If her players use claude.ai or the Claude desktop and mobile apps, she also needs to host the server at a public HTTPS URL and add sign-in before they connect.